`BucketRegion` reports the region of both the bucket and its key in the CloudFormation template for a customer-held Amazon S3 bucket with Enterprise Frontier Safeguards (EFS) on Claude Platform. Beside it, `BucketName` gives the bucket, `KeyArn` gives the KMS key that encrypts it, and `TemplateVersion` returns `"2"`. The role ARNs appear as `IngestRoleArn`, `ReadRoleArn`, `MaintenanceRoleArn`, `MediaErasureRoleArn`, `VerifyRoleArn`, `TranscriptsRoleArn` and `ReviewRoleArn`.

```yaml
BucketRegion:
  Description: The region of the bucket and key.
  Value:
    Ref: AWS::Region
```